On-call staff at a parcel-locker company keep a bookmark just for nights when a warning about the customer-support agents arrives, because the message gives them nowhere to go. The developer had filled in only the values marked as required.

A self-hosted Claude Managed Agents server needs `mail.host`, `mail.from` and `mail.recipients` for email. `console.url` is outside that trio, but risk detection alerts link to it, and they have no link while it is unset. Its value is the address where people open the console on the server, using `https` and no path:

```yaml
console:
  url: https://cma.example.com
```

If the settings file has a `console` section already, `url` is added there, because the server doesn't start with two such sections. On Kubernetes, it goes under `config` in the existing `server` block. A restart applies the change.